**Fetching URLs found in user messages**

Whether a Claude Managed Agents agent's `web_fetch` tool may fetch a URL that appears in the text of a user message can be checked from Terraform. A null value indicates that the setting was not set, and such URLs are then allowed. The attribute that carries this answer is `user_input`, which is read-only. The Anthropic Terraform provider, in public beta, exposes it in the `anthropic_beta_agent` data source under `tools.agent_toolset_20260401.configs.web_fetch.url_sources`.